**Message threads in the Anthropic Go SDK**

A message thread is a beta feature of the Anthropic Go SDK (anthropic-sdk-go) that stores a conversation on the server. Because the server already holds the earlier turns, each request carries only the new messages and does not resend the whole history.

Threads come from `client.Beta.Messages.NewThread(...)`. The constructor takes what `New` takes, so settings such as the model, the token limit and the system prompt are given when the thread is made. Creating the thread does not contact the API. Nothing is sent until the first turn.

```go
thread := client.Beta.Messages.NewThread(anthropic.BetaMessageThreadCreateParams{
	Model:     anthropic.ModelClaudeSonnet5_6,
	MaxTokens: 1024,
	System:    []anthropic.BetaTextBlockParam{{Text: "You are a concise assistant."}},
})

first, err := thread.Send(ctx, anthropic.BetaMessageThreadSendParams{
	Messages: []anthropic.BetaMessageParam{anthropic.NewBetaUserMessage(anthropic.NewBetaTextBlock("What is a goroutine?"))},
})
second, err := thread.Send(ctx, anthropic.BetaMessageThreadSendParams{
	Messages: []anthropic.BetaMessageParam{anthropic.NewBetaUserMessage(anthropic.NewBetaTextBlock("And in one sentence?"))},
})
```

Two param types are involved. `BetaMessageThreadCreateParams` configures the thread, and `BetaMessageThreadSendParams` describes a single turn. In the listing, the second `Send` holds one short follow-up. It includes neither the question about goroutines nor the answer, since both are part of the conversation kept on the server.

Tool use also works on a thread. Calling `thread.NewToolRunner(tools)` returns a tool runner, which runs the SDK's tool loop over that thread.